A film festival sorts submissions into 14 categories, and its screening agent tries to open one multi-agent job per category within a single session. Ten jobs open and the server refuses the eleventh. The developer's first idea is to raise a limit to 14.

That change isn't available on self-hosted Claude Managed Agents. The jobs are dynamic workflow runs, and `workflows.max_open_runs` (`CMA_WORKFLOWS__MAX_OPEN_RUNS`) caps how many of them one session can have open. Its default is `10`, its maximum is also `10`, and its minimum is `1`, so an operator can lower the value but never raise it. At the limit, the server refuses to start another run. Because the cap counts open runs per session, the festival can split its categories between two sessions or group them into ten runs or fewer.